`display`, `budget_tokens` and `block_binding` are fields of the Claude API `thinking` object that cannot appear beside either off type. The off types are `"disabled"` and `"between_tools"`, the second being the value that Claude Sonnet 5.5 takes in place of the first. Any one of the three fields is enough to fail the call with a 400 `invalid_request_error` saying that extra inputs are not permitted. An off setting that passes this check contains the type and nothing more:

```json
{
  "thinking": {"type": "between_tools"}
}
```